The smb-onboard skill is the onboarding skill in Anthropic's Small Business plugin, kept in the GitHub repository anthropics/knowledge-work-plugins. Its reference file, gotchas.md, lists five mistakes for Claude to avoid while setting up a business owner. They are skipping the prove-value step (a live demo on a newly connected tool), asking all five interview questions at once, saving the business profile without showing it first, pitching the platform instead of the capability, and recommending a vendor because it is the one the plugin supports.